The subpoena-triage skill in Anthropic's claude-for-legal litigation-legal plugin scripts what Claude says when legal research coverage is thin: "The search returned [N] results from [tool]. Coverage appears thin for [rule / forum / variant]. Options: (1) broaden the search query, (2) try a different research tool, (3) search the web — results will be tagged `[web search — verify]` and should be checked against a primary source before relying, or (4) stop here. Which would you like?"